**Turning off scheduled prompts in Claude Code sessions**

To prevent Claude Code from creating or running any session-scoped scheduled task, disable the scheduler through the environment. Existing tasks then no longer fire, and neither `/loop` nor the `CronCreate` tool can be used. Listing and cancelling still work through `CronList` and `CronDelete` for as long as tasks remain in the project's `.claude/scheduled_tasks.json` file. The setting that does all this is:

```text
CLAUDE_CODE_DISABLE_CRON=1
```